# Incident review: export results lost on a message thread

**System.** A reporting assistant on the Claude Messages API uses async tools. Its export tool answers Claude's call with a running result, which marks the call as still in progress, and sends the outcome afterward as a late result. Conversations ran on message threads, where a create request starts the thread and every later request is a continue request.

**What happened.** Some exports finished, but Claude never saw them, because the continue requests that carried the late results failed. We found three causes.

1. *Expired threads.* Large exports run for minutes, and a message thread is short-lived. When the call outlived its thread, the request with the late result returned a 404 error.
2. *A false assumption.* Our handler expected `thread_not_found` only on idle threads. That 404 code can come back from a continue request that sends a result even when the thread was just used. Some threads accept no late results, and this error is the only signal of it.
3. *Wrong order.* One code path put a user's note ahead of the late result. A late result belongs in the first message of the request, before any text. Placed elsewhere in `messages`, it can cause a 404 error or the `unexpected tool_use_id` error.

**Fixes.** Every late-result send now handles `thread_not_found`. We keep our own copy of each conversation and, on the error, replay it in a new create request that includes the result. A create request accepts any result that a request without `thread` would accept.

**Remaining risk.** The replacement thread can also expire, and on some threads the error returns on each request with a later result. If most late results for a tool would outlive the thread, we send those conversations without `thread`.